Integrity checks with `md5` and `size_bytes` in the Claude Compliance API need the right reference point, and it differs for files and artifacts in Claude Enterprise chats. For a file, both fields describe the content claude.ai stored and serves, so measure the downloaded bytes and leave the user's original upload out of it. For an artifact, Get artifact metadata computes both fields over the UTF-8 encoding of the version's text. Compare them with the `content` value from the artifact content response, never with the full JSON body.